Usage analytics in Claude Enterprise break spend down by person, team, and model. Their data exports closely match invoices, which helps admins reconcile usage with a bill. The Analytics API makes the same data available to systems a team already uses, such as business intelligence tools, finance systems, and internal dashboards, so that Claude spend can be evaluated alongside other costs.